**How to call a tunneled MCP server from the Messages API in Python**

An MCP tunnel on Claude Platform (research preview) makes a private Model Context Protocol (MCP) server reachable by Claude. From the Messages API, you call such a server with the MCP connector, using the same request format as for any remote MCP server. Only the URL is specific to the tunnel.

1. Confirm that the tunnel is active: it has an active CA certificate and your tunnel stack is connected.
2. Make the request in the workspace where the tunnel was created.
3. Choose one required beta header: `mcp-client-2026-11-21`, `mcp-client-2026-09-15` or `mcp-client-2025-11-20`. Any single one meets the requirement.
4. Build the URL with the host `<subdomain>.<your-tunnel-domain>` and the path that your server expects.

```python
client = anthropic.Anthropic()

response = client.beta.messages.create(
    model="claude-opus-5-6",
    max_tokens=1000,
    messages=[{"role": "user", "content": "Use the hello tool to greet tunnel."}],
    mcp_servers=[
        {
            "type": "url",
            "url": "https://echo.YOUR_TUNNEL_DOMAIN_HERE/mcp",
            "name": "echo",
        }
    ],
    tools=[{"type": "mcp_toolset", "mcp_server_name": "echo"}],
    betas=["mcp-client-2025-11-20"],
)

print(response)
```

The `betas` list carries the beta header value. A beta header unlocks experimental features and new model capabilities ahead of their arrival in the standard API, and this call is made through `client.beta.messages.create`.

The example names `claude-opus-5-6`, but tunnels on the Messages API are supported for all models. Swapping the model leaves the release stage unchanged, because MCP tunnels are a research preview whichever model serves the request.